Back from a long leave, a data analyst named Grace writes onboarding notes from memory: "Link your claude.ai account to Slack, and restate the background each time, because every request starts its own session." A colleague tells her the notes are outdated.

They describe the earlier Claude in Slack, labeled Legacy and now retired. There, each user linked their own claude.ai account, and sessions were spawned per request.

Claude Tag is the second generation of the Claude app in Slack. It uses one agent identity with org-level service credentials, and it keeps one persistent session per thread, shared by the people in it. Grace's revised notes can tell newcomers that channel work runs under the agent identity and that follow-ups belong in the same thread. A one-to-one DM with Claude is the exception, since it uses the person's own account.